# Decision guide: attach in place or copy to a local folder?

Claude Desktop on third-party (3P) on Windows lets the agent handle a workspace folder with file tools and with shell commands, which run in the task sandbox. If the work includes a script or a build, it needs shell commands, and the location of the files decides whether they can stay where they are.

| Where the files are | File tools | Shell commands | For scripts and builds |
| - | - | - | - |
| Network drive, mapped and reachable when the sandbox started | Work | Work | Attach in place |
| Network folder below a DFS link | Work | Never reach it | Copy to a local folder |
| USB stick, SD card or other removable drive | Work | Cannot reach it | Copy to a local folder |

In the first row, the sandbox mounts the attached folder alongside local ones. The DFS row overrides it, even for a drive that was available at sandbox start. Removable drives are excluded because the sandbox does not mount them. One kind of network folder should not be attached for tasks at all: a folder that Windows keeps available through Offline Files, where a rename or save by shell command can delete the file.

**Files inside WSL** offer two choices. Map `\\wsl$\<distro>` or `\\wsl.localhost\<distro>` to a drive letter and attach the mapped drive, or copy the files to a local Windows folder.

Installing Claude Desktop inside Windows Subsystem for Linux is not an option, since no installation path exists there. The Windows app runs without WSL, and the readiness check verifies the built-in operating system virtualization that its task sandbox uses.